# Design note: rolling out an IP allowlist in Claude Enterprise

**Goal.** Limit the covered Claude apps to specific IP ranges so that a stolen user sign-in is much harder for an attacker to use. IP allowlisting is in beta. Owners and primary owners can configure the Claude Enterprise list, and it binds the whole organization, owners included.

**Remote staff.** Devices on unlisted networks lose access to the organization until they connect through a listed network. That includes laptops off the VPN, home Wi-Fi, and phones on mobile data. The block is specific to our organization: affected users can still sign in and work in a personal account or in other organizations.

**Proxy addresses.** Four features connect through `bridge.claudeusercontent.com`:

- Claude in Chrome
- Cowork
- Remote Tools
- Work across apps in the Office add-ins

The network team must find out which address the proxy uses for that host. When it differs from the address used for `claude.ai` and `api.anthropic.com`, it needs to be on the list too.

**Work in progress at cutover.** A chat task that Claude is working on at the moment of the block can go on for as long as 24 hours. From outside the list, the user has no way to open or control that chat, so remote staff should hear about the cutover in advance.

**Organization-wide switch for scheduled runs.** Blocking a user doesn't stop their cloud scheduled tasks from starting runs. If we need to end new runs for all members, an owner can turn off **Scheduled tasks** in claude.ai. The setting is under **Organization settings**, on the Capabilities settings page, in the **Remote sessions** section. Scheduled tasks belonging to Claude in Slack can continue even then.